A long call that keeps getting cut by a proxy in front of a deployed TypeScript MCP server for Claude Managed Agents (anthropics/claude-quickstarts) points to one of two causes: the proxy's idle timeout is under 5 seconds, or it buffers server-sent events (SSE). The HTTP response otherwise stays silent while the agent works, and Bun, proxies and load balancers all drop silent connections, Bun after 10 seconds by default. To let a quiet wait survive, the server emits an SSE keep-alive comment every 5 seconds and raises Bun's `idleTimeout` to 30, both in `src/server-http.ts`.